Auto-review, the Claude Science feature in which Claude checks its work after an analysis that ran code, is off by default. It is turned on with the **Auto-review** setting at claude.ai/science. It can also be turned on or off from **Reviewer settings**, the icon beside **Review** in the chat's activity panel. On Team and Enterprise plans, an Owner needs to allow it first. Auto-review draws down usage faster. When it is off, the Reviewer can still be run on demand.